**Numbered versions are in, the Preview is out**

Version numbers 5, 5.1 and 5.2 are supported in both families: Claude Mythos 5, Claude Mythos 5.1, Claude Mythos 5.2, Claude Fable 5, Claude Fable 5.1 and Claude Fable 5.2. Claude Mythos Preview is not included, even though the Claude API does list it for the same feature. This is the Fable and Mythos coverage on Claude Models on Google Cloud (Anthropic managed) for the advisor tool, the beta Messages API feature that gives an executor model guidance from a higher-intelligence advisor model.